**Two delivery routes for admin settings in Code sessions**

An administrator checking how a setting reaches a Code session in Claude Desktop on 3P (third-party) has two possibilities to consider. The app may pass the value straight to the Claude Code process that runs the session, or it may supply the value as managed policy. Configuration keys in the first group are called always-applied keys. Every key that Claude Desktop on 3P passes to a Code session travels by one of these two methods.